`migrate.grantTo` is the Helm chart value that Kubernetes installs of self-hosted Claude Managed Agents use in place of `store.migrate_grant_to` (`CMA_STORE__MIGRATE_GRANT_TO`). Either form names the database role that your servers use when a different role runs the server's `migrate` command. Each migration then grants the named role the privileges that it needs. `store.migrate_grant_to` has no default and applies only with `store.backend: postgres`. Outside Kubernetes, use that setting, and on Kubernetes, use the chart value.